**Q: I set the allowed workspace folders policy for our Claude Desktop deployment. I figured it only governs local folders, so Code sessions over SSH aren't covered. Correct?**

Not since v1.22209.0. For third-party (3P) deployments, Claude Desktop v1.22209.0 (2026-07-16) updated the allowed workspace folders policy so that it also applies to Code sessions on SSH hosts.

For those sessions, the policy is evaluated against the folders on the remote host. If your developers work in Code sessions over SSH, make sure the policy allows the folders they use on the remote machine.